The **AWS** tile appears in the Claude Console after a click on **Connect workload** on the Workload identity page, found at `platform.claude.com/keys/workload-identity`. Selecting the tile starts a wizard for Workload Identity Federation (WIF) with AWS. The wizard walks through registering the federation issuer, creating a service account, and creating a federation rule, and it creates those resources itself.